A farmers-market vendor directory uses string matching to decide whether a webpage contained the stall application deadline, and it stops browsing when a date-like pattern turns up. The rule often quits too early.

With Claude's browser use tool (`browser_toolset_20260801`), the model makes that judgment. After each round, `claude-opus-5-6` reads the results that the application returned: page text, accessibility trees, screenshots and tab state. If it needs more, it sends further member calls (browser operations such as `left_click` or `read_page`) with `stop_reason: "tool_use"`. The application runs them in order and answers each one again. Otherwise Claude returns a text response for the user, which ends the loop.

The directory can drop its pattern check and look at the response. A `tool_use` stop reason means another round, even when a text block accompanies the calls.